A grant-research assistant sometimes returns a response that seems cut off. It contains a request to the stronger consulting model but no answer, and the developer's code logs it as a failure and starts over.

The response is a paused turn. The Claude advisor tool (beta, type `advisor_20260301`, header `advisor-tool-2026-03-01`) lets an executor model consult an advisor model that Anthropic runs server-side. A dangling advisor call, meaning one issued but not yet run, ends the Messages API response with `stop_reason: "pause_turn"` and a `server_tool_use` block that has no result. The advisor runs once the turn is resumed, so the application should resume the turn.

One condition applies: `pause_turn` appears only when no client `tool_use` block in that same turn is waiting for the application's result. If one is waiting, the stop reason is `"tool_use"`.